Documentary editors log footage with an agent for weeks at a time, and the studio's cluster administrator wants room for bigger threads. The studio deploys self-hosted Claude Managed Agents on Kubernetes.

By default, the event read limit, the most bytes of one thread's events that a server reads into memory, follows the container's memory limit. In the server Helm chart, that is `server.resources.limits.memory`, which defaults to 6 GiB and gives a 1 GiB read limit. Raising it to 10 GiB gives 2 GiB. If the deployment sets `server.goMemLimit`, raise that value too.

Then apply the change from the installed release's archive, not a newer one, passing every values file and `--set` value now in use to the first command:

```bash
helm upgrade cma-server kubernetes/server/chart --namespace cma-server --wait
kubectl -n cma-server rollout restart deployment -l anthropic.com/role=server
kubectl -n cma-server rollout status deployment -l anthropic.com/role=server --timeout=5m
```